Claude on Amazon Bedrock is the API layer that Jamf chose for embedded automation; Amazon Bedrock is a platform for building generative AI applications and agents at production scale. At the time of Anthropic's case study, Jamf had API-based implementations underway through it for more deeply embedded use cases. The company's library of 285 use cases served as a pipeline for identifying which workflows merit deeper integration.